**Reading and setting password strength configuration in Stytch**

Checking how password strength is configured for a Stytch Project, and then setting that configuration, takes a pair of tools. An AI assistant reads the configuration by calling `getPasswordStrengthConfig` and sets it by calling `setPasswordStrengthConfig`. The writing tool is named with "set," while the SDK configuration tools in the same list use "update." Both password strength tools come from the Stytch MCP Server, part of the Stytch plugin in the Claude marketplace.